**Q: Did anything change about how much I can use Claude on a paid plan when Opus 5.5 came out? I used to hit the cap in the afternoon.**

It did, if your plan is one of four. With the release of Claude Opus 5.5, Anthropic raised the five-hour usage limits, the caps on use counted over a five-hour window, for Pro, Max, Team, and seat-based Enterprise plans. The Enterprise part is specific: Anthropic named seat-based Enterprise plans. A related change arrived in the same release for Claude Code, where Pro and Team Standard plans began defaulting to Opus.